Sensemaking Discussion, a phase of the grades 3–5 science lesson in Anthropic's `k12-lesson-plan-creation` skill, runs as Think-Write-Pair-Share and then moves to the whole class. The teacher sequences student responses from simple observations toward mechanistic explanations. The teacher also pushes explicitly toward the crosscutting concept (CCC), with prompts such as "What pattern do you notice in your data? What does that tell us about cause and effect here?"